Add a Telemetry Destination Workspace is a beta organization endpoint of the Claude API. It adds a single workspace to the workspace list of a telemetry destination, which is a target that workspaces' spans go to. The call is a POST, and both the destination and the workspace are named in the path:

```
POST /v1/organizations/telemetry_destinations/{destination_id}/workspaces/{workspace_id}
```

Each request handles one workspace. Whether the added workspace is covered or left out depends on whether the destination's list is an `include` list or an `exclude` list.